**Q: I've embedded Python in other stacks before without much drama. What was wrong with Wiz's PDF setup before it ported the library with Claude Code?**

Two problems stood out in Anthropic's Wiz customer story: overhead and inconsistency. Wiz's codebase is Go, so running the Python library pypdf meant wrapping it in a resource-intensive sandbox, essentially a mini virtual machine. That sandbox hurt performance and couldn't run everywhere.

Wiz ended up with a split. Some environments used the sandboxed Python approach, and others relied on incomplete Go packages. Different tools therefore produced different results for the same file. Wiz engineer Liron Levin said, "We had a large discrepancy," adding that it made the code more complicated and that he never felt safe just running it.